# One step below the default: how three Claude models respond to less effort

"Default effort" means different things on different models. The effort parameter governs how much a Claude model thinks, calls tools, and verifies its own work, and each model has its own default on the Messages API. Going lower usually cuts cost per task and is often faster. The accuracy surrendered depends on both task and model, as Anthropic's results show.

## Claude Sonnet 5.5 (default `high`)

Long-horizon coding makes effort a real tradeoff. Dropping to `medium` cost about 7 points on the SWE-bench Pro subset, for about 59% of the cost per task. On an internal agentic-coding benchmark the score went from 77.8% to 62.7%. When a checker can identify failed tasks, re-running only those at higher effort converts the tradeoff into a saving.

## Claude Opus 5.5 (default `medium`)

The step down to `low` trades accuracy for speed. The typical DRACO task took 84% less time and the score fell 13.3 points. On HLE, time dropped 30% and the score 3.4 points. On an internal set of physics problems, time dropped 47% and the score 14.0 points.

## Claude Fable 5.2 (default `high`)

On DeepResearch Bench II, a task cost $4.82 USD at `high`, $2.16 USD at `medium`, and $1.49 USD at `low`. The `high` setting scored 3.3 points above `low` for 3.2 times the cost, and `medium` showed no measurable gain over `low`.

## Reading the research results together

Claude Fable 5.2 lost little at `low` on one research benchmark, while Claude Opus 5.5 lost 13.3 points on another. Both the model and the benchmark differ between those results, so they establish that the effect varies without explaining why. For a research workload, measure the model you ship.